**Which entries in my `tools` setup need editing when `claude-mythos-5-1` becomes `claude-mythos-5-2`? We use desktop control and an advisor model.**

Both of those need a change. For computer use, Claude Mythos 5.2 returns a 400 error for a `tools` entry of type `computer_20251124` on every platform except Amazon Bedrock, where the earlier tool works. Declare `computer_toolset_20260801` instead, and update your agent loop for the toolset.

For the advisor tool, which is in beta, the model running the request is the executor. A Claude Mythos 5.2 executor accepts only two advisors, so set the advisor's `model` to `claude-mythos-5-2` or `claude-fable-5-2`. An advisor left on Claude Mythos 5.1 or Claude Fable 5.1 returns a 400 error.